**My plan for a detailed background in a Zoom Layers app is to send each piece to the screen with its own `drawImage` call as soon as it's ready. That's fine for performance, isn't it?**

The Zoom plugin's performance tips for Layers API immersive mode (in anthropics/knowledge-work-plugins) advise the opposite. They recommend minimizing `drawImage` calls by batching updates, and pre-rendering complex backgrounds to a canvas. `zoomSdk.drawImage` is the method that adds backgrounds, overlays and borders from a JavaScript `ImageData` object, not base64. Compose the pieces on a canvas first, then pass the result in one call:

```javascript
const canvas = document.createElement('canvas');
canvas.width = 1280;
canvas.height = 720;
const ctx = canvas.getContext('2d');
// ... draw on canvas ...
const imageData = ctx.getImageData(0, 0, canvas.width, canvas.height);

const { imageId } = await zoomSdk.drawImage({
  imageData,
  x: 0, y: 0,
  zIndex: 0
});
```